**`permission_mode` in Claude Code hook input**

`permission_mode` reports the current permission mode in the JSON input of a Claude Code hook, a handler that runs automatically at a lifecycle event. Its value is one of `"default"`, `"plan"`, `"acceptEdits"`, `"auto"`, `"dontAsk"` or `"bypassPermissions"`. The mode labeled **Manual** arrives as `"default"` and never as `"manual"`, so scripts that match `"default"` keep working. Not all events receive this field.

```json
{
  "permission_mode": "default",
  "hook_event_name": "PreToolUse"
}
```